**`revoke-key` comes last in a key replacement**

`revoke-key` is the `cma-server-admin` subcommand that revokes an environment key of self-hosted Claude Managed Agents. It identifies the key by ID through `-key-id`, and `list-keys` with the same `-base-url`, `-env` and `-key-file` flags finds that ID.

```bash
echo "$ANTHROPIC_API_KEY" | ./cma-server-admin revoke-key \
  -base-url http://127.0.0.1:8400 -env env_01595EKxaaTTGwwY3kyXdtbs \
  -key-id etok_01AbCdEfGhIjKlMnOpQrStUv -key-file -
```

Wait until no worker uses the old key. A worker still on a revoked key gets a `401` error and gives up the session it was serving.